A 403 is what sandbox code receives when it asks the Claude API to redact a memory version, archive a memory store, or create, update or delete stores or memories. A key from the session's organization and a key from another organization produce the same status. This memory store restriction on `limited` cloud sandboxes in Claude Managed Agents (beta) is marked "already fails", which means it applies even before December 14, 2026.